Custom tools in Claude Managed Agents self-hosted sandboxes (beta) are tools of your own that the self-hosted worker serves. The worker is the process on your infrastructure that claims sessions and runs tool calls. What it serves can include tools from an MCP server inside your network: you wrap that server as custom tools, which lets you skip an MCP tunnel.